**Q: My workspace header disappears whenever I use the tool runner in PHP. I set `anthropic-workspace-id` in the client's `extraHeaders`, which I thought applied to every Claude API request. Bug?**

That is how `extraHeaders` behaves in the Claude API PHP SDK, and it's the reason not to use it for this header. The tool runner and the Managed Agents methods send their own `extraHeaders`, and those replace the ones on the client, so your workspace header is dropped on those calls.

If your key isn't scoped to one workspace, set `anthropic-workspace-id` in a middleware instead, registered under the `'middleware'` key of the client's `requestOptions:`. A header added that way also reaches the tool runner and the Managed Agents methods. For individual `create()` calls you can pass `workspaceID:`, which wins over the middleware's header.